# Failure Modes and Countermeasures at Delight.ai

A customer support agent can fail in several ways, and Delight.ai, which builds such agents with Claude as a primary model, meets each with a different mechanism. The pairings below draw on the account of Clara Park, a software engineer on Sendbird's AI/ML team.

**A user tries to manipulate the agent.** Prompt injection is the risk here; Park's illustration was a person falsely claiming that a paid membership is free. Delight.ai runs safeguards against it while the support conversation is under way.

**The agent hallucinates.** Once a conversation has ended, a separate analytics pass checks for hallucinations. The same pass classifies topics and analyzes sentiment. Both this pass and the live safeguards belong to the company's multi-model architecture.

**Requests hit rate limits.** Park called rate limit errors critical, since customers buy an AI agent precisely to get 24/7 support and any gap is a product failure. Delight.ai therefore treats Amazon Bedrock and the direct Anthropic API as peer routes to Claude. An internal proxy looks at real-time latency, error rates, and capacity, and picks a route request by request.

**One provider slows down or throttles traffic.** Two routes give provider-level redundancy, so such an event on one of them doesn't automatically reach the customer. Park counted Bedrock as another capacity path for reliability.

**A single path limits infrastructure options.** Running both routes gives more regional and infrastructure flexibility than one would. Park also credited Bedrock with additional enterprise-ready infrastructure, regional flexibility, and compliance alignment for some customers.